Opening her terminal one morning, a mobile app developer sees a setting value she never chose and has never seen before. She asks a teammate whether something went wrong with her configuration.

Nothing broke. In April 2026, Anthropic made xhigh the default effort level for Claude Opus 4.7 in Claude Code. It was a new level, sitting between high and max, that gives users more control over the tradeoff between reasoning and latency on hard problems. Anthropic said it chose this default because it believes xhigh is the best setting for most coding tasks.

The company also said existing Claude Code users who had not manually set their effort level would be upgraded to xhigh automatically. She had never picked one, so the change applied to her. She can still adjust effort manually if a different level suits her work.